**Migrating SDK-created agents to files produces new ones**

Application code calls an SDK once to create a Claude Managed Agents agent, and later someone copies its configuration into `agents/summarizer.md` to bring it under version control. Syncing that file leaves two agents: the earlier one and a newly created one. The outcome is identical if the original was made in the Console or with the one-off command `ant beta:agents create`. The reason is a limit of the Anthropic CLI's `ant apply`, which cannot adopt resources created by other means.